**`"fallbacks": "default"`**

`"default"` is a string value for the `fallbacks` parameter of the beta Claude Messages API, the opt-in server-side retry used when the requested model declines for policy reasons. It requests the requested model's server-defined default fallback configuration. On a model that doesn't support fallbacks, the request runs on the requested model alone, so a declined request stays declined.

```json
{
  "model": "<requested model>",
  "fallbacks": "default"
}
```